`@JsonClassDescription`, `@JsonTypeName`, `@JsonPropertyDescription`, `@JsonIgnore` and `@JsonProperty` are the five annotations that add information to a tool's JSON schema in the Anthropic Java SDK. They apply to tool classes, the Java classes passed to `addTool(Class<T>)` on the builder of the beta `MessageCreateParams`.

| Annotation | Effect |
|---|---|
| `@JsonClassDescription` | Describes when and how to use the tool |
| `@JsonTypeName` | Sets the tool name |
| `@JsonPropertyDescription` | Describes a parameter in detail |
| `@JsonIgnore` | Excludes a `public` field or getter |
| `@JsonProperty` | Includes a non-`public` field or getter |